Comparing the research preview of Claude Enterprise MCP tunnels with the current release shows two image differences: the proxy goes by another name, and a tunnel client image exists only on the newer side. In the research preview's Helm chart 2, the proxy is `mcp-proxy` and nothing corresponds to a client image. On the current release, the proxy is `tunnel-gateway` and the client is `tunnel-client`. A team's list of images written for chart 2 therefore needs both names when it moves to the current release.